**With the Zoom MCP tools, I assume `search_meetings` is all Claude needs to call to get a meeting's summary and linked docs. Correct?**

Not according to the Zoom plugin's zoom-mcp skill, which uses two calls. The pattern is named "Search Then Inspect Assets". Claude first calls `search_meetings` to find the meeting, then calls `get_meeting_assets` with `meetingId` set to the meeting's ID or UUID. The skill, part of the partner-built Zoom plugin in Anthropic's knowledge-work-plugins repository, describes this as the main MCP pattern for retrieving summaries, recording references, linked docs and other meeting-related assets.

```text
Step 1:
search_meetings
  q: "product roadmap"
  from: "2026-03-01"
  to: "2026-03-06"

Step 2:
get_meeting_assets
  meetingId: "MEETING_ID_OR_UUID"
```